**Which agent settings can I safely blank out for a single Claude Managed Agents session without risking an error?**

`system` and `skills` can be cleared with no exceptions. In the `agent_with_overrides` object that you pass as `agent` when creating a session (Managed Agents is in beta), set the field to `null`, written `None` in Python. A list field such as `skills` also accepts an empty array.

```python
session = client.beta.sessions.create(
    agent={
        "type": "agent_with_overrides",
        "id": agent.id,
        "system": None,
        "skills": [],
    },
    environment_id=environment.id,
)
```

The other three fields carry restrictions, each a 400 error. Clearing `model` always fails. Clearing `tools` fails while the session's effective `skills` is non-empty. Clearing `mcp_servers` fails while the effective `tools` has an `mcp_toolset` referencing one of the agent's servers.